An unfinished git operation or a detached HEAD leaves Claude Code without a branch that it can commit to and push. A detached HEAD is solved by checking out a branch, and a rebase in progress by completing it. When you see `A merge, rebase or similar is unfinished here`, you can either complete the operation or abort it, though an abort can throw away work. These requirements belong to `/ship`, the command that opens a pull request, which you repeat with unchanged arguments afterward.